**Existing users and a new directory sync**

Members who already have Claude for Government accounts keep them when the agency turns on SCIM directory sync, so deleting accounts beforehand is unnecessary. Deactivating someone in the directory, however, does not reach their account until it is matched to its directory entry. The match uses the email address. It happens once a provisioning rule, which places directory users by group, names the person's organization, and no later than the next sign-in of someone who is in an organization. From that point the account is linked.